Two cutoff dates are published for Claude Mythos 5.1 (`claude-mythos-5-1`), and they coincide. The training data cutoff is June 2026. The reliable knowledge cutoff, defined as the date through which the model's knowledge is most extensive and reliable, is June 2026 as well. Both fall before the model's release on September 1, 2026. Only organizations verified through Anthropic's verification programs can use this model.